**Thin tool definitions and the invalid calls they cause**

Too little information about a tool is the usual reason that Claude sends an invalid call through the Claude Messages API. The remedy during development is to write more detail into each tool's `description`, the plain text that explains what the tool does and when to use it. For a bad call that has already arrived, tell Claude what the problem is so that it can make a corrected attempt. That message is a `tool_result` block with `"is_error": true`.